**Worked example: preparing a pipeline review with the Claap plugin**

A sales manager has added the Claap plugin to Claude and wants to prepare for a pipeline review. The steps below use capabilities that Claap describes in its Claude marketplace listing.

First, the manager asks which objections have been coming up. The plugin lets Claude search every call, either by keyword or semantically (by meaning). Claap has already labelled the calls by objection, as well as by pain point, feature request and competitor mention, so those categories exist before the search begins.

Next, the manager turns to the deals themselves. Claude can query deals, companies and contacts along with their CRM fields. The team keeps a saved view in Claap for tracking objections, so the manager asks Claude to pull it, and the answer arrives in the format the team already uses. Claap names objection trackers, MEDDIC and SPICED as examples of such saved views.

The plugin's tool list shows what is available for this kind of reading. For deals, companies and contacts it includes `get_deal`, `get_deal_view`, `get_company`, `get_company_view`, `get_contact` and `get_contact_view`. For recordings there are `get_recording`, `get_recordings`, `get_recording_view` and `get_recording_transcript`. It also has `get_email` and `get_user`, plus listing tools such as `list_companies`, `list_company_fields` and `list_admin_automations`.